**Finding the structured result after a send in Go, Ruby or PHP**

You configured a format, sent a turn on a Claude message thread (a beta feature, header `message-threads-2026-08-12`), and now need the decoded data. Go writes it into your own struct: `Send` unmarshals into whatever `Params.OutputConfig.Format.Schema` points to. PHP attaches it to the reply's text blocks as `parsed` when `send()` runs and `outputConfig` names a model class. Ruby puts it on the reply as `reply.parsed_output`, once `thread(...)` has been given this argument:

```ruby
output_config: {format: MyModel}
```

No later turn can switch formats, so set yours when creating the helper.